Oskar copied a colleague's old Claude Code configuration, hoping to change how the shortcuts for editing words behave in the prompt. The file contains `keybindingFlavor`. He has changed its value several times, restarted, and even moved the line from his project file to `~/.claude/settings.json`, but the keys act the same way every time.

Nothing is wrong with his setup. In Claude Code, `keybindingFlavor` is deprecated and has no effect. The word-editing shortcuts always follow readline conventions, whatever the key is set to. Its location makes no difference either: it has no effect in user, project, local, or managed settings.

Oskar can delete the line from his file. If what he wants is vim key bindings in the input prompt, a separate setting named `editorMode` provides them, and it can go in any settings file.